**Planning memo: one Claude request builder for several models and organizations**

Our shared library builds Messages API requests for teams that run different Claude models. It needs rules for when to attach structured outputs, meaning JSON outputs (a schema for the reply) and strict tool use (`strict: true`, a schema guarantee for tool inputs).

**Rule 1: check the model.** Attach them for Claude Opus 5.6, 5.5, 5 and 4.8; Claude Sonnet 5.6, 5.5 and 5; Claude Haiku 5.5 and 4.5; and Claude Fable and Claude Mythos at versions 5, 5.1 and 5.2, subject to rule 2. Teams on the earlier Claude Opus 4.7, Claude Opus 4.6, Claude Opus 4.5 or Claude Sonnet 4.6 are covered too.

**Rule 2: check the organization.** The model name alone does not settle the question. When a CMEK organization calls a Claude Fable or Claude Mythos model, both features are unavailable. The builder omits `output_config.format`, omits `strict` from every tool, and passes the output to our own validation code.

**Rule 3: use the canonical parameter.** The builder emits `output_config.format`, which is the API-level name. It does not depend on `output_format`, a convenience parameter that only some SDK methods, such as `.parse()`, accept.

**Rule 4: count strict tools.** A request to Claude Opus 5.6 or Claude Sonnet 5.6 can hold at most 256 tools marked `strict: true`, so the builder rejects a larger set for those two models before sending.

| Model | CMEK organization | Builder action |
|---|---|---|
| Claude Mythos 5.2 | yes | omit both features, validate in code |
| Claude Mythos 5.2 | no | attach |
| Claude Haiku 4.5 | no | attach |